So that the figures can be checked, and so that a run which could not update the dashboard still says what it would have written, each run's records go into the chat reply too. It makes no difference whether they were saved. They appear as the `replies.md` summary table rather than raw YAML, and the key and `data_complete` keep those exact names. This is a standing requirement for live-dashboard runs in the Claude for Manufacturing plugin.